Suppose a chat begins under one of your accounts and its next turn is about to be sent from another. After a move from Claude Sonnet 5 or Claude Opus 4.1, 4.5, 4.6, 4.7, 4.8, 5, or 5.5 to Claude Opus 5.6 (`claude-opus-5-6`), route that Messages API turn with care. Send it from the account where the conversation started, or from an account linked to that one.